**`environment_id`, `agent` and `resources`**

These three fields of a Claude Managed Agents session object describe what the session is made of. A session is a running agent instance inside an environment, which is a template for provisioning containers. `environment_id` is a string with that environment's ID. `agent` is an object containing the agent configuration. `resources` is an array listing whatever is attached to the session: files, repos and memory stores.